**Design note: recovery in an async tools client for Claude Managed Agents**

This note covers a client that runs tools for Claude Managed Agents sessions (beta, header `managed-agents-2026-04-01`) with async tools on. In these sessions the agent calls tools from short scripts that it writes and continues working while calls are open.

*Durable records.* The client learns about calls from an event stream, and that stream is not permanent. It can drop, or the server can end it with no error once several minutes pass without an event. The client therefore makes two writes per call to storage that survives the client itself: the call's ID before the tool starts, and the result before it is sent. After a lost stream, the client reconnects to the session.

*Retries.* A result delivery that hits a network error, a 429, or a 5xx status is repeated. The call stays waiting until a result reaches it, and a duplicate result leaves the call unchanged. The thing to repeat is the sending of the stored result.

*Server-side closure.* At an interrupt, for example, the server can close a call that our code is in the middle of running. Whatever we send for that call is ignored, while our code continues, and a self-hosted worker can also still run it. The client watches for the error result that the server writes, which is how it learns of the closure.

*Session status.* A `running` status doesn't prove that the agent is active. After a model refusal or an error, the agent can stop with its scripts still open, and those scripts can keep the session `running`.